**Self-check quiz: Anthropic's Claude Sonnet 5 triage measurements**

The questions concern an issue-triage agent measured on August 19, 2026, with three runs per setting, on a 20-issue job and a long variant. "Input trimming" means image resizing plus tool search, and a change under 10% counts as no change.

**1. Once prompt caching is on, is anything left for input trimming to save?**
Yes. Caching alone cost $0.57 USD a run on the 20-issue job and $1.38 USD on the long one; trimming took off 26% and 21%.

**2. What does the 88% figure compare?**
Caching and trimming together against the 20-issue job with caching off, at $3.36 USD a run.

**3. Which cache prices underlie these costs?**
Claude Sonnet 5's list prices: $2.50 USD per million tokens for cache writes and $0.20 USD for reads, applied to the responses' usage fields and averaged over the runs.

**4. Compaction cost 7% less on the 20-issue job. Is that a win?**
No, it is below the 10% bar. With its trigger at 50,000 input tokens, compaction ran once, close to the end of each run.

**5. Why did the prune change nothing on that job?**
It had a 2,000-character threshold, and no search result went over it.

**6. Did the long job reuse the short job's settings?**
No. Compaction moved to 80,000 input tokens, and context editing cleared at least 40,000 tokens once the prompt passed 50,000, retaining the three most recent tool uses.

**7. How much of the long job's prompt came from the cache?**
With no lever, 95% of prompt tokens; with context editing or the prune, 85%. The prune's share was 89% on the first request after a task boundary and 81% on other requests.